**How do I force developers to log in to our organization in Claude Code? I can't find a toggle in the Enterprise Admin Console.**

The console has no way to require it. Only a managed settings file on the developer's computer can, because such a file applies to every Claude Code session on that computer. Console settings apply only while the developer is signed in to your organization, and a sign-in lasts up to about a month. With no file in place, a developer is free to sign in to another organization or to skip signing in altogether.

There is a cost to weigh first: the small managed settings file that requires the sign-in also stops Claude Desktop from working on that computer.